**One key for many linked organizations**

Suppose a company has a parent organization with two linked organizations, Acme Engineering and Acme API, and wants directory data for both from the Claude Compliance API. It does not need a separate credential per organization. Data from each linked organization under the parent is returned to one credential, provided that it is a Compliance Access Key covering the parent organization.